**Q: Am I right that the report-builder skill is meant to generate its workbook with code instead of filling in cells one at a time?**

Yes, that's right. The output template for report-builder, part of Anthropic's small-business plugin in the anthropics/knowledge-work-plugins repository, tells Claude: "Build the workbook with a script rather than assembling cells by hand."

It gives two reasons. A script is faster, and it reruns identically the next month. The workbook in question is the XLSX file that follows the chat summary on every run, with a Summary tab, one tab per metric group and a Raw data tab.